Part of a wave of worker queries can be set aside without any warning if the check command is given the smaller WAVE limit once the run has reached round ESC_ROUND, the escalation round. The limit on queries per round is WAVE only in earlier rounds, and it becomes WAVE_DEEP from the escalation round onward. For that reason one number is used in both places that need it: the judge's plan brief and the ledger.py check. `/math-proof:siege`, in the math-proof plugin for Claude Code, calls this per-round number {CAP}.